**Briefing: what the Windsor.ai for Web Analytics plugin contains**

The Windsor.ai for Web Analytics plugin for Claude bundles a connector, a set of skills, slash commands and an analyst. This briefing covers the connector, the skills and the analyst.

**Connector.** The plugin has one connector, Windsor Web Analytics, and the host it connects to is mcp.windsor.ai.

**Skills.** There are seven: `google-analytics-4`, `google-business-profile`, `google-search-console`, `product-analytics`, `seo-tools`, `web-analytics-get-started` and `web-analytics-insights`. Three are named after a single Google product, and two (`product-analytics` and `seo-tools`) each read from a family of tools. The remaining two have broader roles:

- `web-analytics-get-started` sets up Windsor.ai for Web Analytics and gets the user to a first answer. It covers signing in to the Windsor.ai web analytics MCP (Model Context Protocol) server and connecting or reconnecting data sources such as Google Analytics 4 and Google Search Console.
- `web-analytics-insights` reports, ranks, compares and trends website and search performance across data sources, among them Google Analytics 4, Google Search Console, Google Business Profile, Bing Webmaster Tools and PageSpeed Insights.

**Analyst.** The plugin's marketplace listing describes `web-analytics-analyst` as a "Web analytics and SEO analyst for Windsor.ai." It is meant for multi-step work that spans GA4 (Google Analytics 4), Search Console, Google Business Profile, Bing Webmaster Tools, PageSpeed Insights, and the SEO (search engine optimization) and product analytics tools.